Whether the existing tests can even run on the target runtime is the version delta that matters most for ordering an uplift, the code-modernization plugin's term for a same-stack version bump. Phasing without a record of those deltas is, in the words of the `modernize-brief` command, "planning blind". Claude is therefore instructed not to guess at deltas, not to end its turn while an agent is still running, and not to write the brief early. A missing record is first produced through the delta-catalog step of `/code-modernization:modernize-uplift $system <source> $target_stack` or by the version-delta-analyst agent. The required file is `DELTA_CATALOG.md`.